**Q: I maintain an MCP server. SEP-3392 went Final. Do I need to ship a protocol update, and where is the reference implementation I should test against?**

No protocol update is needed, and there is nothing to test against. SEP-3392, titled Extension Lifecycle and created 2026-09-25, is a Process SEP for the Model Context Protocol (MCP). It alters process only and leaves every message on the wire as it was. Because it is a process document, it has no protocol implementation. What it delivers on reaching Final is documentation changes and directory moves for extension specifications, such as placing them under `specification/beta/` or `specification/stable/`. The SEP is a historical record of the accepted design, so consult the current MCP specification and its changelog for authoritative requirements.